# Version guide: four Claude Code behaviors that depend on the version number

The same action produced different results in older Claude Code versions. These four thresholds help explain what a given installation did.

**v2.1.210: oversized memory index.** `MEMORY.md`, the auto memory index, has read limits of 200 lines or 25KB. Before v2.1.210, an index over the limit was cut short on the next load, silently, and nothing signaled the problem when the file was written. Now Claude receives an error after such a write.

**v2.1.211: what counts toward those limits.** Before v2.1.211, Claude Code measured the raw file, so YAML frontmatter or comments could trigger the over-limit error although the loaded content was within bounds. Now the measurement covers only loaded content, and frontmatter and block-level HTML comments are excluded because they are stripped before loading.

**v2.1.214: `pkill` matching Claude Code.** Before v2.1.214, a `pkill` command in a Bash tool call ran on Linux even when its pattern matched the Claude Code process, which killed the session mid-turn. Now Claude Code checks the pattern of `pkill` or `pkill -f` with `pgrep` and refuses the command if the result includes its own process ID. It refuses on Linux only.

**v2.1.224: undelivered teammate messages.** In an agent team, a message is written to the recipient's inbox file. Before v2.1.224, Claude Code reported the message as sent even if that write failed. Now the sending agent's tool result carries the error, with no terminal banner:

```text
Failed to write to researcher's inbox — nothing was sent. Try again, or message the lead.
```